HIPAA readiness disqualifies an organization from one job on Claude Platform: creating the user profiles and enrollment links through which a vendor's customers (end customers) apply to Anthropic for zero data retention (ZDR). The organization doing that job must be without HIPAA readiness, must be on the Claude API, and must be set to **Customer use** in the Verification Portal. Usually it is the same organization that serves end customers.